Google Cloud customers who want every Claude Platform feature, with authentication through their Google Cloud IAM credentials, billing through Google Cloud, and usage counted against their existing Google Cloud commitment (commitment retirement), gained a generally available way to get it on October 22, 2026. On that date Anthropic announced general availability of the offering that combines these things, named Claude Models on Google Cloud (Anthropic managed).